A dashboard for a self-hosted Claude Managed Agents work queue has four fields to read: `depth`, `pending`, `oldest_queued_at` and `workers_polling`. They arrive in one object that is labeled by its `type`:

```
{type:"work_queue_stats", depth, pending, oldest_queued_at, workers_polling}
```

This object is the result of the beta work queue stats call, made in the SDK with `client.beta.environments.work.stats(environment_id)` or over REST with `GET /v1/environments/{id}/work/stats` and the `managed-agents-2026-04-01` header.